A browser-based writing studio has a Node back end that fetches Claude models for a dropdown menu, passing a beta name with the request. The developer is moving to `@anthropic-ai/sdk` 1.0.0, the TypeScript SDK version that first uses Claude API version `2026-10-21`, and finds no place for the beta name in the call's parameters.

`Anthropic.ModelRetrieveParams` and `Anthropic.ModelListParams`, the parameter types of the non-beta Models methods, no longer have a `betas` property. Listing models with beta headers is done through `client.beta.models`:

```typescript
// Before
const page = await client.models.list({ betas: [beta] });

// After
const page = await client.beta.models.list({ betas: [beta] });
```

Retrieving a single model with beta headers moves to `client.beta.models` in the same way. The dropdown code then receives `BetaModelInfo` in place of `ModelInfo`.